To follow pace, heart rate or weight over time, Claude on iOS can draw a line chart; to set one day's or week's activity against another, a bar chart; and for goals and milestones, a progress indicator. Each appears inside the chat, and the user can tap an element to learn more about the data point behind it. These health visualizations are native iOS charts built from Apple Health data, offered in beta to US users with a Pro, Max or Ultra plan.